An engineer has blocked out an afternoon to write company-name matching code. Her employer sells a warehouse-scheduling assistant that uses Claude on Amazon Bedrock, and she must confirm that a distributor qualifies to have retained conversations kept in storage it controls.

The check belongs to Enterprise Frontier Safeguards (EFS), which a platform offers only to eligible end customers. Eligibility is confirmed against Anthropic's eligibility list: the platform gets the ID of the newest list (it starts with `elst_`), downloads the list to its own systems, and looks for the end customer in it. The platform's Anthropic account team already has a script for this, so she can ask for it before writing anything.

The same account team is the contact if the distributor does not appear on the list. A match lets her go on to create the distributor's user profile and attest that it is listed.